Priya maintains the backend of a small logistics app and uses Claude Code most days. She has noticed that she only finds out about new features by accident, and she wants a regular way to hear what has changed, at a time that suits her calendar.

Anthropic has a webinar for this, titled "What We Shipped: Feature Updates, Tips, and Live Q&A with the Claude Code Team". It is described as a monthly look at what the team has shipped and how to get the most out of Claude Code. The webinar is listed on claude.com as on demand, so Priya can watch it whenever she has time. The featured speakers are Adam Wolff and Thariq Shihpar of Claude Code at Anthropic, and Kacie Jenkins of Claude Code Marketing at Anthropic.